# How to re-declare instructions, tools and effort after on-demand compaction

With on-demand compaction in the Claude API (beta `compact-2026-09-04`), a signed `compaction` block replaces the messages that it summarizes. Some settings that lived inside those messages stop working when the first request adopts the block, meaning that it sends the block in their place. Follow these steps when building that request.

1. **List what was inside the summarized range.** Text instructions in `role: "system"` messages stop applying at adoption. So do `tool_addition` and `tool_removal` blocks, unless the compaction block has a `tool_changes` field.
2. **Look for `tool_changes`.** The field appears when the compaction request also carried the `inline-tools-2026-09-15` beta header, and it records the net tool changes of the summarized messages. If it is present, return the block unmodified, send that header on every request that includes the block, and re-declare no tool change. If it is absent, the block carries no tool changes and you restate them yourself.
3. **Place one `role: "system"` message correctly.** It goes on the adopting request, directly after that request's new `user` turn, and stays there on later requests:

```text
assistant  compaction block
...        kept turns (appended since the compaction request)
user       new turn
system     re-declared instructions and tool changes
```

   Inserting it between the block and the kept turns breaks the thinking in those turns.
4. **Check effort.** A per-message effort level set in a summarized message is lost as well. Turns run at the request's top-level `output_config.effort`, or at the model's default when that is unset, until a later message sets a level.